Hours into a session, a genealogy research assistant built in C# is carrying piles of old archive lookups. The developer trims them with custom code and cannot find a built-in option in `Anthropic.Models.Messages`.

The fitting feature is context editing, and the Anthropic C# SDK keeps its configs among the beta-endpoint types in `Anthropic.Models.Beta.Messages`. The compaction configs, `BetaMessage` and `BetaRequestMcpServerUrlDefinition` are in that namespace too. All of them are used with `client.Beta.Messages.*`.

On the beta `MessageCreateParams`, the assistant sets:

```csharp
ContextManagement = new BetaContextManagementConfig
{
    Edits = [new BetaClearToolUses20250919Edit
    {
        Trigger = new BetaInputTokensTrigger(30000),
        Keep = new BetaToolUsesKeep(3),
        ClearAtLeast = new BetaInputTokensClearAtLeast(5000)
    }]
},
Betas = ["context-management-2025-06-27"]
```

`Trigger`, `Keep` and `ClearAtLeast` are optional. The `compact-2026-01-12` value is the wrong one here, since it belongs to `BetaCompact20260112Edit`.